**Q: Rank Fable 5.2, Haiku 5.5, Opus 5.6 and Sonnet 5.6 by price for me. Any capacity trade-off as I go down?**

A: Base prices per million tokens, input then output, from highest to lowest:

1. Claude Fable 5.2: $8 / $40
2. Claude Opus 5.6: $4 / $20
3. Claude Sonnet 5.6: $2 / $10
4. Claude Haiku 5.5: from $0.10 / $0.50

The first two steps down each halve the price. Note that the Claude Haiku 5.5 figures are "from" prices. You lose no capacity along the way: every one of the four has a 1M-token context window and a 128K-token max output on the synchronous Messages API. They differ elsewhere, in latency, default effort and knowledge cutoff.